**Building a retry helper for Claude refusals: what do I delete from the copied request?**

*New to this. I clone the refused request, attach the credit token and point it at another model. Is anything in the clone forbidden?*

One field has to go: `fallbacks`. Fallback credit (beta) lets a retry on a fallback model redeem the token that a refusal returns in `stop_details.fallback_credit_token`, and that retry must not carry `fallbacks`.

Six fields are yours to change: `model`, `max_tokens`, `stop_sequences`, `stream`, `metadata` and `service_tier`. Your helper can switch the model, stream a retry whose original didn't stream, or attach different metadata without harming redemption. Other fields follow tighter rules. For example, `messages`, `system` and `tools` must match the refused request, and `speed: "fast"` can be removed but not added.